**Q: My CI script connects with `--server-card` in the MCP Inspector CLI. I want to tell "there's no card here" apart from "the network hiccupped". Can I do that from the exit code?**

Yes, the lookup of a Server Card (the JSON document describing a remote MCP server) fails in three distinguishable ways:

- **Exit `1`, code `usage`:** neither the URL you gave nor its `/server-card` location has a card. The error lists the URLs that were tried.
- **Exit `4`, code `server_card_unavailable`:** a network error, a server error, or no answer within `--connect-timeout`.
- **Exit `12`, code `fetch_refused`:** the destination guard refused the address.

Your hiccup case is `4`. Exit `1` is shared with other refusals, such as a missing required card input, so read the error message too.